Teams in Claude Managed Agents (beta) are flat: a coordinator agent at the top and its subagents directly below. A design where a research lead runs its own group of researchers while also serving under another coordinator does not fit, since delegation cannot be nested. The researchers can be put straight on the top coordinator's roster instead. In configuration terms, the one-level rule says that a roster member must not have its own `multiagent` field.